Requests such as "what's missing from the books," "write the P&L narrative for this month," "just reconcile, no packet," or "flag the duplicates and missing receipts" ask for reconciliation work without a refreshed forecast and without distributing anything. Anthropic's small-business plugin lists these as the examples for calling one skill directly rather than through the /close-month command. That skill is month-end-prep, and wanting the reconciliation alone is the only case in which direct use is intended.